Halfway through an overnight grading job, Yuki's script dies because one verdict from the grading model cannot be read. By morning she has no score at all.

Her script parses an LLM judge's verdict as XML, and that step can fail. The recorded end-to-end evaluation in the Claude Cookbook guide "Retrieval augmented generation" (July 2, 2024, with Claude 3.5 Sonnet as the judge) hit the problem on one question of a 100-question run and logged this line:

```
ERROR:root:XML parsing error: mismatched tag: line 3, column 601
```

The run then continued with the remaining questions. Yuki can follow the same approach: handle the parsing failure for each question separately, log the error, and move on to the next one. These evaluations can take a while to run, so surviving one malformed verdict saves her from repeating the whole job.